**Q: Polyglot repo here: Node, Python, Ruby, Rust, Go and Gradle. Are the usual registries reachable from a Claude Code cloud session?**

Yes, under **Limited** network access with **Allow package managers** checked, the setting of a new cloud environment. The default allowlist includes registry.npmjs.org, registry.yarnpkg.com and jsr.io for JavaScript; pypi.org and files.pythonhosted.org for Python; rubygems.org for Ruby; crates.io and rustup.rs for Rust; proxy.golang.org and sum.golang.org for Go; and repo1.maven.org, maven.google.com, services.gradle.org and plugins.gradle.org for the JVM. Go has a caveat: `go get` can still fail for a module even though the Go hosts are allowed. If your organization has the unified HIPAA configuration applied, check its network access rules for the domains sessions can reach.